**Refactored how we build `billing_policy`, and now everything is a 400**

*Hi all! The beta header is there, the profile ID is one of ours, and nothing else changed. We just rewrote the helper that assembles the billing settings for Claude API calls. No error code comes back. Ideas?*

Inspect what the new helper emits. In linked billing (beta), the Claude API returns a `400 invalid_request_error` with no error code when `billing_policy` has a missing or invalid field, and the fix is to correct `billing_policy` itself. Compare the object you send now with one that worked before the rewrite, checking for a dropped field or a changed value. To bill a customer, for example, `bill_to` should read exactly `"user_profile"`.